**Q: I set `"disableAllHooks": true` in my project's `.claude/settings.json`, and some hooks are still firing. I thought "all" meant all?**

Its reach depends on where the winning value is set. When Claude Code takes `true` from a settings file outside managed settings, such as your project file, it disables project and local hooks, and in most cases user and plugin hooks as well. These keep running:

- managed hooks that your organization deploys
- Agent SDK hooks
- hooks from plugins force-enabled in managed `enabledPlugins`

Only managed settings can disable managed hooks. Also check for other files that set `disableAllHooks`, because Claude Code applies the highest-precedence value, which may not be yours.